**A colleague told me one team at Deepgram has Claude writing about 95% of its code. Is that true, and are there other numbers?**

Your colleague has it right. Anthropic's case study on Deepgram, the speech-model startup, reports that the company's most productive engineering team runs roughly 95% Claude-written code. That figure describes one team, not the whole company.

Two other sets of results appear alongside it. Deepgram documented 3–5x gains on team projects, while individuals reported more than 2x on routine work. The company also replaced roughly 80% of its legacy research stack with a new agent-native environment. Note the difference in how the productivity numbers are described: the team gains were documented, and the individual gains were self-reported.